# Structured outputs as a classification tool

Application code that routes customer feedback needs predictable fields. A paragraph of prose describing a customer's mood is hard to branch on, while a JSON object with a known set of keys is easy to use. Structured outputs on the Claude API address this need: the developer sends a JSON schema with the request, and Claude's response follows that schema. A JSON schema is a description of the fields a JSON object contains and the type of each one.

Content classification is a natural fit. With structured outputs, a piece of content such as customer feedback is sorted into categories that a program can act on, and values like the category, the tags and the sentiment come back as JSON that matches the schema.

In the Python SDK, the schema can be expressed as a Pydantic model, which is a class that inherits from `BaseModel` and declares typed fields:

```python
from pydantic import BaseModel


class Classification(BaseModel):
    category: str
    confidence: float
    tags: list[str]
    sentiment: str
```

Each field covers one part of the judgment. The `category` and `sentiment` fields are strings, `confidence` is a floating-point score, and `tags` is a list of strings. A single request returns all four values.

The feature is stable, not beta, wherever it is offered: the Claude API, Amazon Bedrock, Amazon Bedrock (bedrock-runtime), Claude Platform on AWS, Claude Models on Google Cloud in both its Anthropic managed and Google managed forms, and Microsoft Foundry.